**What happens to files Claude read or edited when Claude Code compacts**

Up to five file paths carry over when a session on Claude Code v2.1.345 or later is compacted into a summary. They belong to the most recently modified of the files Claude read or edited, and they let Claude reopen those files. A path is not the file's text. When Claude holds only a file's path after compaction, the user can recognize it by the file name appearing with the label `Referenced file`.